The alternatives brief template in `ask-caisey.md` (Claude for Financial Advisors plugin) asks CAISey, CAIS's assistant, for every alternative investment position of a household. Each needs its account, fund name and share class, manager and strategy, and whether it is a drawdown fund or an evergreen or interval fund; commitment, called to date, unfunded commitment and NAV with as-of dates; capital calls, contributions, distributions, subscriptions and redemptions since the window start; upcoming capital calls; lockup and redemption terms; and IRR, TVPI, DPI and RVPI, marked net or gross. The follow-up names unstated fields in `{missing}`: "For the same positions, please give {missing}. Please name the household you are answering about."